# The token behind a Zoom Video SDK session

A client cannot join a Zoom Video SDK session without a JWT (JSON Web Token), a signed token that carries a payload of named fields called claims. The Session Join Pattern guide in the partner-built Zoom plugin of Anthropic's knowledge-work-plugins repository flags this requirement in bold: "**CRITICAL**: You need a JWT token to join sessions. Generate from your SDK credentials." Those credentials are the SDK key and the SDK secret, and each has its own job. The key goes into the payload, and the secret signs the token.

The guide's payload has five core claims:

| Claim | Contents |
|---|---|
| `app_key` | the SDK key |
| `iat` | the issued-at time |
| `exp` | the expiry time |
| `tpc` | the session name |
| `role_type` | the role of the user who joins |

The role is a number. A `role_type` of 0 marks a participant and 1 marks a host. Both of the guide's generator functions, one written in Python and one in Node.js, use 1 when the caller passes no role, so their tokens are host tokens by default.

The two time claims are expressed in Unix seconds. The guide takes the current time and subtracts 30 to get `iat`, then adds two hours to get `exp`. In Python this reads:

```python
iat = int(time.time()) - 30
exp = iat + 60 * 60 * 2  # 2 hours
```

The product `60 * 60 * 2` is 7,200 seconds, so the two-hour validity period is measured from the backdated `iat`.